**Q: My coworker and I both ran out of Claude usage today, but her message mentioned continuing with usage credits and mine just said the limit was reached. Why the different wording?**

Your coworker is on a paid Claude plan with usage credits enabled in Usage settings. For those users, the usage limit message reads "5-hour limit resets [time] - continuing with usage credits." It appears only for members who have access to usage credits. The wording you saw, "5-hour limit reached - resets [time]," is the standard blocking error that Claude shows when someone hits their plan's limit within a five-hour session, and it tells you when Claude will be available to you again.